**Why couldn't my agent fetch a page?**

*My Managed Agents session won't open a URL with `web_fetch`. Where should I look?*

In Claude Managed Agents (beta), `web_search` and `web_fetch` run on Anthropic's servers, not in the sandbox, and several limits apply. Check each one:

- The tool's own domain list.
- Your organization's web search and web fetch settings in the Claude Console.
- The environment's allowed hosts, if the session uses a `limited` cloud environment.
- For `web_fetch` only, whether the URL has already appeared in the session. The tool opens only URLs that have.

The last rule is easy to overlook: a URL on an allowed domain is still not opened if it has not yet appeared in the session.